**Which tool accompanies a custom skill in a test request**

One beta request carries both the uploaded skill and a tool when the Claude Cookbook's October 15, 2025 tutorial tries out a custom skill from Python. Its `test_skill` helper names the skill in `container` and, in that same Anthropic Python SDK call to `client.beta.messages.create`, passes a single-entry `tools` list. The entry is the code execution tool, with type `code_execution_20250825` and name `code_execution`.

```python
tools = [{"type": "code_execution_20250825", "name": "code_execution"}]
container = {"skills": [{"type": "custom", "skill_id": skill_id, "version": "latest"}]}

response = client.beta.messages.create(
    model="claude-sonnet-5-5",
    max_tokens=4096,
    container=container,
    tools=tools,
    messages=[{"role": "user", "content": test_prompt}],
    betas=["code-execution-2025-08-25", "files-api-2025-04-14", "skills-2025-10-02"],
)
```